**Q: I'm new to the field and trying to work out who to follow. Can Lacuna Research help Claude find people, not only papers?**

Finding people is one of the listed capabilities of the Lacuna Research connector for Claude. Claude can locate researchers in three ways: by the topic they are working on, by the institution they are at, or by the venue where they publish. You might ask who works on a subject you are studying, who is at a particular institution, or who publishes at a conference such as ICLR. The marketplace listing puts Lacuna's author count at 215,000, across deep learning, computer science and AI.